**How `setMcpServers()` reads the `tools` key (TypeScript Agent SDK)**

`setMcpServers()` treats the `tools` key of an in-process MCP server's config in three ways. A list with entries replaces the current tool policies. An empty list clears every policy on the server. A config without the key leaves the current policies in place. Policy lists require TypeScript Agent SDK v0.3.301 or later, and the call disconnects other in-process servers, or servers an earlier call added, if they are omitted.

```typescript
// records comes from createSdkMcpServer()
const replace = { ...records, tools: [{ name: "delete_record", permission_policy: "always_ask" as const }] };
const clear = { ...records, tools: [] };
const keep = { ...records };
```